Skills that a user creates or uploads in Claude Desktop for Claude for Government are stored on the user's device. A skill is a set of instructions, optionally with scripts and resources, that Claude loads when a task matches it. Because these skills live on the device, they are available only on that device unless the user moves them to another computer.